**Finding when a long run went bad**

Carlos leaves ten minutes of traffic running against a Model Context Protocol (MCP) server and suspects it degrades partway through. A single overall figure can't show when that happens, and frequent status lines clutter his log.

Two MCP Inspector load testing flags address these separately. `--load-progress <sec>` sets how often a progress line is printed on stderr, with a default of `5` seconds. `--load-interval <sec>` additionally reports the run as a time series, split into buckets of that length.

```bash
mcp-inspector --cli <server> --method tools/call --tool-name search \
  --tool-arg query=mcp --load --load-duration 600 \
  --load-progress 30 --load-interval 60
```

Carlos now sees a progress line every 30 seconds, and the run is also reported in 60-second buckets that he can compare from first to last. Both flags require `--load`.